Choosing a Helm release name other than `mcp-tunnel` affects the subject of your Workload Identity Federation rule for Claude Platform MCP tunnels, which are in research preview. The subject names the ServiceAccount used by the chart's setup component, which lives in the release namespace and is derived by Helm's `fullname` convention. Render the chart and read the actual name first, then create the rule:

```bash
helm template <release> ... | grep -A2 'kind: ServiceAccount'
```